Upgrading to the newest SDK version is the fix when a Claude SDK tool runner's request for a conversation summary gets a 400 because of an output control. In on-demand compaction (beta header `compact-2026-09-04`), the runner leaves such settings off the summarization call, where the API refuses them, and puts them back for the turns that follow. Three settings are affected: `stop_sequences`, `output_config.format` (`output_config.format_` in Ruby), and a `tool_choice` whose type is `any` or `tool`.